**The `spellcheck` setting in Claude Code**

`spellcheck` is an optional setting added in Claude Code 2.1.235. It underlines misspelled words in the prompt input as the user types. For the checking, it relies on a spelling program that the user already has installed, and the changelog names three that it can use: `aspell`, `hunspell` or `ispell`.